**Three questions, asked in order: unblocking a server tool on the Claude API**

A travel-planning agent uses the `web_search` server tool alongside its own client tool for hotel prices. One follow-up request fails with a message containing `was found without a corresponding ... block` (the dots stand for varying text). The error means that a server tool was still waiting to run, its `server_tool_use` or `mcp_tool_use` block having no result block yet, and that the new request stood in its way.

Collect the full error text and the previous response's `stop_reason`. Then go through the questions below and act on the first one answered yes.

**1. Does the message end with ``but no `<name>` tool was provided`` or `is not available after the last message`?**
In the first ending, `<name>` is the tool, `web_search` for this agent. The request has stopped defining the tool. Resend with the `tools` array used before, and for an MCP tool include the same `mcp_servers` as well.

**2. Was `stop_reason` equal to `tool_use`?**
The user message carried content after its `tool_result` blocks. The travel agent might have followed the hotel prices with a line such as "now compare these." Strip the message down to `tool_result` blocks alone, with one for every client `tool_use` block.

**3. Was `stop_reason` equal to `pause_turn`?**
A user message was added after the paused response. Delete it, so that the final item in the request is the paused response in an `assistant` message.

The order settles overlapping evidence. If the error says that `web_search` was not provided and the prior `stop_reason` was `pause_turn`, question 1 is the case that applies.